The effort parameter steers how much a Claude model thinks under adaptive thinking, and its default on the Claude API depends on the model. Claude Fable 5.2 defaults to `high`. Claude Opus 5.6, Claude Sonnet 5.6 and Claude Haiku 5.5 default to `medium`. A request that should run at any other level has to set effort explicitly.